Samuel has written three parsers for his prompt evaluation, one for Python, one for JSON and one for regular expressions. His test cases contain only a task description, so his script guesses the language from keywords in the task and sometimes picks the wrong parser.

Code-based grading in the Claude Academy course "Claude with Google Cloud's Vertex AI" removes the guessing. The code grader needs each test case to state its expected output format, which goes in a `format` field:

```json
{
    "task": "Create a Python function to validate an AWS IAM username",
    "format": "python"
}
```

The grader reads that value to choose the validator. Samuel does not have to label his dataset by hand. Since a prompt generates his test cases, he adds `format` to the example output structure in that dataset generation prompt, and the field is then included automatically.